**Logging lost reasoning from a streaming handler**

A handler that consumes Claude API stream events, and logs thinking blocks that were dropped, should capture the report at the very beginning, from the `message` object that `message_start` delivers. It should also be ready to overwrite that value, since a mid-stream fallback puts the authoritative report in the last `message_delta` event. In both places the field is named `input_transformations`, and it exists only when the request sent the `thinking-binding-controls-2026-08-01` beta header to a thinking-capable model.